Two tickets reached Tomasz the morning after his logistics company restricted which folders Claude Desktop may use. A data engineer on Windows could no longer work through WSL or an SSH connection to her own machine. A new hire found that a project folder on the approved list was nowhere on his laptop.

Neither is a fault. The company is on the Enterprise plan, and an owner limited workspace folders in Organization settings > Capabilities (beta, Claude Desktop 4.29.0 or later). Whenever folders are limited there, WSL and localhost SSH are blocked. Listing a folder also doesn't create it: a folder that is missing from a computer stays missing. Tomasz can tell the engineer that the block comes with the folder limit, and he has to create the new hire's folder some other way.